Adding a host to a Claude Tag Bundle credential is one of the updates that must carry the credential's secret in the same request. A Bundle credential lets Claude call an outside service from Slack, and its `allowed_hosts` list names the service's hosts. In the Claude Tag API (beta, Claude Enterprise organizations only), omitted fields normally keep their values, but some updates are exceptions that need the secret resent. No response from this API contains the secret, so it has to come from your own copy.